**`--effort` (Claude Code CLI)**

`--effort` sets the effort level for the current Claude Code session. The options are `low`, `medium`, `high`, `xhigh`, `max`, and `ultracode`, and the available levels depend on the model.

```bash
claude --effort high
```

On the main conversation's model, the flag overrides the `modelSettings` and `effortLevel` settings for this session. The choice doesn't persist.